**Team and Enterprise in Anthropic's nonprofit data handling webinar: a comparison**

A nonprofit may run Claude on Team or on Enterprise, and Anthropic's webinar "Claude for Nonprofits: An Admin's Guide to Data Handling and AI Policy" keeps track of the difference. The session walks live through the Claude Academy tutorial "Claude for Nonprofits: Data handling and your AI use policy", and each step is labeled as applying to Team, Enterprise or both. An admin can therefore tell which steps concern their own organization.

| Topic in the webinar | Team | Enterprise |
|---|---|---|
| Written answers on how Claude handles the nonprofit's data | Covered | Covered |
| HIPAA-readiness | Does not apply | Applies |

**Covered for both.** The written answers on data handling address Team as well as Enterprise. They include links to public pages, so an ED (executive director), a board or counsel can check the answers for themselves.

**Limited to one.** The webinar also covers how to think about three kinds of information: donor information, client information and health information. Alongside that topic, it explains where HIPAA-readiness applies, and the answer is Enterprise only. An admin whose nonprofit is on Team still gets written data handling answers from the session, but HIPAA-readiness does not extend to Team.